Once a reported problem has been fixed, a scheduled reviewer needs a way to say so that a program can read. The Claude Cookbook's scheduled repository reviewer (Claude Agent SDK, Python) handles this in its resumed follow-up run. The prompt tells the agent to keep the original ids for findings that still apply and to list separately the ids of earlier findings that have stopped applying. That separate list in the structured reply is named `resolved`.